Finding out through a 400 error that a model can't handle the `wait` tool is avoidable on the Claude API. Code can look the model up first and decide whether to use async tools (running results sent now, final results sent later) based on what it reads. That matters when the model was released after the known list of supported IDs, such as `claude-opus-5-6` and `claude-haiku-5-5`, was written. The lookup goes to the Models API, and the value to read on the model is `capabilities.async_tools.supported`.